A chief technology officer hears that exposure will be "much smaller" after hardening and asks how much. Stage 1 (Default Attack Surface Reduction) of the attack-surface-analysis skill, in the Claude Security plugin for Claude Code, tells Claude to report numbers, not adjectives.

The report gives the lines of code (LoC) that the gates, patches closing off unused code, would make unreachable, determined by reading and stated both absolutely and as a percentage of core LoC. It records what was counted as "core", because the percentage is meaningless without that. It also gives the entry points that the gates would close out of the total, and each candidate's axis movement, such as pre-authentication to post-authentication or 0-click to 1-click. Finally, it lists what the regression suite covers by functionality and states that the suite has not been run.